**Can our customers share a retrieval index or cache in our Specialized Access product? I assumed only their uploaded files needed separating.**

Separation covers much more than files. For a Constrained Offering at the Specialized Access tier, the Anthropic Cyber Defender Program Requirements, which apply to approved offerings in the Cyber Verification Program, require each Approved End Customer's data to be kept apart from every other Approved End Customer's. This tenant isolation means logically isolating Inputs, Outputs, files, artifacts and model context. Model context includes any session, memory, cache, retrieval index, and tool or agent state used with a Program Model. The standard is that one customer's data or activity cannot reach a Program Model invocation made for another customer, or affect an Output or deliverable provided to one.